**I assumed the Benevity connector in Claude was only for companies with a Benevity login. I'm on Claude Pro by myself, so am I out of luck?**

You can use it. The Benevity connector, which lets Claude search Benevity's database of verified nonprofits, is available to every user on a paid Claude plan: Pro, Max, Ultra, Team, or Enterprise. A Pro subscription qualifies. You don't need a Benevity account either, and the connector requires no authentication with Benevity. To get started as an individual user, open Settings > Connectors in Claude, select Browse connectors, choose Benevity, and follow the instructions to enable it.